A marketing analyst belongs to two groups in her company's Claude Enterprise organization. One group's custom role blocks a Google Drive tool, and the other group's role sets it to "Always allow." The administrator, Devon, expected the block to win and is surprised that she can use the tool.

This is how connector permissions work for members whose role is set to "Custom." They are additive across roles, the same as capabilities. When a member's groups give them more than one custom role, the most permissive grant for each tool applies, so her "Always allow" grant outweighs the "Blocked" one.

Adding a stricter role therefore won't take the tool away from her. Devon has to make sure that none of her roles grant it. If nobody in the company should have the tool, he can block it in the organization-wide tool policy under Organization settings > Connectors, which caps every role grant.